Opposing counsel expects a Word file, and so does the partner who will mark it up next. A legal assistant assumes that anything Claude writes will arrive as chat text, so he has budgeted time to copy it into a blank document and fix the formatting.

That step isn't needed. Claude can analyze Word documents and produce its outputs in the same .docx format. Legal documents typically have to stay in .docx for redlining and collaboration, and a deliverable that Claude creates in that format slots into the existing workflow without conversion.

In practice, he gives Claude the Word document and asks for the result as a Word document too. The Claude Academy NDA review example works this way, with Claude delivering the review standards guide as a Word file.